# Troubleshooting: changed behavior without errors on Claude Opus 5.6

The symptoms below can appear in Messages API applications after a move from Claude Opus 5.5 or an earlier Opus model.

## The interface looks idle, or the client times out

**Cause:** Claude Opus 5.6 delivers each thinking summary, the condensed account of its reasoning, only once the reasoning has finished.

**Fix:** An interface that streams summaries can indicate progress by other means, or swap the summaries for thinking titles, a beta feature. With LiteLLM or another client that waits for text, increase the timeout.

## A replayed conversation has lost its reasoning

**Cause:** The conversation may have gone through a different account. Thinking blocks written by Claude Opus 5.6 are valid only in the producing account or one linked to it, and the API drops them in any other. On the Claude API, accounts are organizations.

**Fix:** Record which account started each conversation and replay it there. If conversations must move among organizations that you own, ask your account team about linking them.

## The agent lost a tool result that it still needed

**Cause:** Context editing (beta) cleared the result. Claude 5.5 and earlier models get advance notice of the clearing, and Claude Opus 5.6 gets none.

**Fix:** Verify that the agent saves important results early enough, with the memory tool as one option. Where it doesn't, name the relevant tools in `exclude_tools`.

## A decision or handoff note had no effect

**Cause:** The text sat in a system message placed immediately after tool results, where Claude Opus 5.6 might ignore it.

**Fix:** Put an introductory line first. A message that held only "Use the second plan" could open with "Here is the decision from the reviewer:".